**We're only moving to a newer version of the same stack. Why does modernize-brief insist on a `DELTA_CATALOG.md`, and what if we don't have one?**

In the code-modernization plugin that move is an uplift, and an uplift's phase order is decided by its version deltas, above all by whether the existing tests can even run on the target runtime. The modernize-brief command calls phasing without the catalog "planning blind", so the file is required.

If it is missing, the command has Claude produce it first, either with the version-delta-analyst agent or by running this through its delta-catalog step:

```
/code-modernization:modernize-uplift $system <source> $target_stack
```

Claude is told to wait for the result, never end its turn while an agent is still running, never write the brief before the catalog exists, and not guess at deltas.